**Moving beyond the deprecated error callback signature on iOS**

An iOS Zoom contact-center integration that implements the deprecated error callback signature and nothing else runs into what the partner-built Zoom plugin for Claude calls error callback signature drift. The iOS troubleshooting page in the plugin's contact-center skill resolves this in two steps. Compatibility wrappers are kept where they are needed, and the app adds an implementation of the following callback:

```
onService:error:detail:description:
```